Content Types and Rendering Targets is an in-scope area of the MCP Apps Working Group, the group behind the official Model Context Protocol (MCP) extension for interactive user interfaces. It covers support for different content types and for methodologies like generative UI. Interoperability with external protocols is also part of the area, with A2UI (https://a2ui.org/) and AG-UI (https://ag-ui.com/) as named examples.